Version header errors in the Claude Platform Compliance API come in two forms, both 400 `invalid_request_error`:

```text
anthropic-version: header is required
anthropic-version: "2026-10" is not a valid version
```

The first means that `anthropic-version` was omitted, and only some endpoints return it, such as the Security posture endpoint. The second means that the value is empty or is not an available version; every endpoint returns it, repeating the value sent. Setting an available API version on every request avoids both.